In a project whose `is_coordinated` is true, the Claude Compliance API reports where each attached file sits by giving its path, measured from the root of the project. No separate path field exists on the `ProjectFile` object, which describes a binary file in the List project attachments response. The path is delivered in the field that otherwise carries a display name like `document.pdf`, which is `filename`.